# Decision guide: which call creates an enrollment link on your platform?

To let an end customer use an Anthropic program through your product, you create an enrollment link for their user profile (the record that identifies their traffic to Anthropic) and give it to them. They then link the profile to their own Anthropic organization in the Verification Portal, `portal.anthropic.com`.

**Do you need a link at all?** Skip it if no customer of yours needs an Anthropic program through your platform. Skip it as well if link creation isn't enabled for your organization.

**Where do you run?**

| Platform | How to create the link |
|---|---|
| Claude API | `POST /v1/user_profiles/{id}/action_urls` with `action.type` set to `enroll_end_user` |
| Claude Platform on AWS | `POST /v1/user_profiles/{id}/enrollment_url`, with no body and the header `anthropic-beta: user-profiles-2026-08-18` |
| Microsoft Foundry deployment hosted on Anthropic | From the Claude API organization that created the user profile, since `action_urls` is not available on Microsoft Foundry |

The `action_urls` and `enrollment_url` endpoints both return `url` and `expires_at`.

**Which SDK method?** The Python call for `action_urls` is:

```python
action_url = client.user_profiles.action_urls.create(
    "uprof_011CZkZCu8hGbp5mYRQgUmz9",
    action={"type": "enroll_end_user"},
)
```

The link is then in `action_url.url`. For Claude Platform on AWS, the method sits under the beta namespace:

- Python: `client.beta.user_profiles.create_enrollment_url()`
- TypeScript: `client.beta.userProfiles.createEnrollmentURL()`
- Go: `client.Beta.UserProfiles.NewEnrollmentURL()`
- CLI: `ant beta:user-profiles create-enrollment-url`

**Is there anything else to link?** On some cloud platforms, yes. You also have to link your cloud accounts, in addition to the customer linking their profile.